**I'm new to building MCP servers. Once a tool has a name, what else goes into designing it well?**

Three things stand out in the best practices reference of the mcp-builder skill in Anthropic's anthropics/skills repository. First, the description must describe the tool's functionality narrowly and unambiguously, and it must precisely match what the tool actually does. Second, each operation should stay focused and atomic. Third, tools should provide annotations that help clients understand their behavior: `readOnlyHint` (does not modify its environment), `destructiveHint` (may perform destructive updates), `idempotentHint` (repeated calls with the same arguments have no additional effect) and `openWorldHint` (interacts with external entities). Annotations are hints, not security guarantees, and clients should not base security-critical decisions on them alone.